A solutions architect has to explain to his team, in a few sentences, how sound and picture get from a live Zoom call to the system that transcribes and analyzes them.

The meeting-bots guide in the Zoom plugin from anthropics/knowledge-work-plugins lays out three parts. The first is the Zoom meeting itself. The second is the bot, a headless application that runs on Linux with the Zoom Meeting SDK. Data flows in both directions between the meeting and the bot, and the bot receives raw audio and raw video. The third part is an AI pipeline, which takes that media from the bot and performs transcription and analysis.

In this architecture the AI pipeline has no direct connection to the meeting. The Linux bot sits in between, so the architect can assign one person to the Meeting SDK bot and another to the transcription and analysis pipeline behind it.